Writing a parser on a Friday afternoon, a backend developer needs to know which top-level keys to expect when she asks the Claude Compliance API for an organization's configuration. The call `GET /v1/compliance/organizations/{organization_id}/settings` returns a `SettingRetrieveResponse` object with four fields:

- `type`, which is optional and defaults to `"effective_organization_settings"`
- `api_keys`, an array of objects
- `organization_id`, a string
- `settings`, an array

Her code should tolerate a missing `type`, since that field is optional. The `settings` array needs the most care, because its items are not all alike: each one can be Boolean, Integer, String or one of 11 more types. A parser that assumed every setting was a true-or-false value would therefore mishandle part of the list.